**Rank users by request count instead of tokens? Also want the lightest users first.**

Both are possible on the legacy Claude Enterprise endpoint `GET /v1/organizations/analytics/user_usage_report`. The `order_by` parameter picks the metric that users are ranked by: `total_tokens` (the default), `output_tokens`, `requests` or `uncached_input_tokens`. The `order` parameter sets the sort direction, either `desc` (the default) or `asc`. With neither set, the users with the most total tokens come first.

This request lists users by request count, lowest first:

```
GET /v1/organizations/analytics/user_usage_report?starting_at=2026-03-01T00:00:00Z&order_by=requests&order=asc
```